A developer of a support-ticket triage bot wrote a cron script that grabs an identity token from the Idira agent and saves it to disk. When the script runs late, the token expires and calls to Claude fail.

In the file-based setup for Idira Secure Workload Access (SWA) with Workload Identity Federation, spiffe-helper does this job. It fetches a JWT-SVID, the short-lived token carrying the workload's SPIFFE ID, from the SWA Agent. It writes the token to a file and replaces it before it expires. The Claude API SDK reads that file, located through `ANTHROPIC_IDENTITY_TOKEN_FILE`, and rereads it whenever it needs a new access token.

To fetch the JWT-SVID in application code, use a token provider instead: a function passed to the SDK that gets the token from the SWA Agent. That route needs a third-party SPIFFE library and isn't available in every language.